**Q: I keep seeing Jane Street mentioned as a Claude customer. What kind of company is it?**

Jane Street is a global trading firm. It builds the models, strategies and systems that price and trade a wide range of financial instruments. Anthropic profiles the firm in a customer case study titled "Frontier intelligence a trading firm can trust," which says Jane Street's edge depends on the quality and speed of its quantitative research. That dependence on research speed frames the rest of the case study, which reports how Claude models changed the number of studies Jane Street researchers could run and how quickly they could test them.